**Q: Why does the fto-triage skill want every output to open with a big disclaimer, and what does it say about who decides on launch?**

The fto-triage skill calls its "This is not a freedom-to-operate opinion" notice the loudest guardrail in the ip-legal plugin, part of Anthropic's claude-for-legal repository. Claude is instructed to put it at the top of every output, without dropping it, softening it or letting the reader skim past it. On the launch question, the disclaimer says that the decision to launch, make, use, sell or import is a business decision informed by a formal freedom-to-operate (FTO) study and counsel's judgment, not by the triage. It adds that a registered patent attorney or agent evaluates before anyone relies on the triage for a product decision.